A workshop facilitator named Tomás is walking between tables while attendees pitch very different agents: one for a bike shop's help desk, one for on-call engineers, one for a book club's meetings. Each person asks what kind of data their idea can draw on, and he wants a short answer that covers everyone.

The freeform breakout of Anthropic's Agent SDK workshop describes data for six tool categories, which are the groups of tools a participant can enable:

- `knowledge` uses `knowledge_base.json` and/or `documents.json`.
- `schedule` uses `calendar.json`.
- `support` uses `customers.json` and `tickets.json`.
- `ops` uses `services.json`, `alerts.json` and `runbooks.json`.
- `code` uses an actual code directory, selected with `DATA_DIR`.
- `memory` creates `memory_store.json` automatically at runtime.

Tomás points the bike shop toward `support`, the on-call idea toward `ops`, and the book club toward `schedule`.